Run 3 of Anthropic's Claude Code Migration Kit was a C → Rust test on 2026-06-11 that forced the expensive-referee path. Its purpose was to exercise two paths that Runs 1–2 had dissolved away, deny rules firing for real and the Step 4 survey build, and to live-test the fixes made after Run 2. It used the same repository as Run 2 and reused the Step 1–2 artifacts: the rulebook with all amendments, the inventory and the depmap (dependency map). The translated targets were deleted to reopen the queue.